**Commands fail right after switching VPN**

Nadia, a consultant, switches VPNs at a hotel and immediately starts a task in Claude Desktop on 3P (third-party). The first `curl` commands miss her company's proxy, and her habit is to restart the app.

On macOS and Windows, the sandboxed shell that runs those commands uses its own copy of the PAC (proxy auto-configuration) script. The download can fail when the sandbox starts, for example right after a VPN change. A response that isn't a PAC script, such as a sign-in page, also counts as a failure.

For the address in the OS proxy settings, the app retries for about a minute, then again when new commands start in the sandbox. Once a retry succeeds, commands that start afterward use the script without an app restart. A failed download leaves in place a script that the shell already has from the same address.